`CLAUDE_CODE_OAUTH_TOKEN`, as used by Claude Code's self-hosted runner, gained a second possible prefix ending in version 2.1.332: the prefix can end in `oat02-` as well as `oat01-`. Anthropic's changelog for that release tells operators to update proxy rules and log scrubbers that match `oat01-`, and to mask the whole value of the token.